**Q: I'm using the advisor tool with Claude Fable 5.2 doing the main work. I assumed I could pick any Claude model as the advisor, maybe a cheaper Opus. Is that allowed?**

It isn't. With the Claude API's advisor tool, the model doing the main work is the executor, and a Claude Fable 5.2 executor accepts just two advisor models: `claude-fable-5-2` or `claude-mythos-5-2`. That rules out Opus models, and it rules out Claude Fable 5.1 as well.

Claude Mythos 5.2 is available only to organizations verified through Anthropic's verification programs, so without that access your one choice is `claude-fable-5-2`. The restriction is a breaking change from Claude Fable 5.1, so recheck the advisor model in any setup you migrate.